**My manager is sure that filling up Claude's million-token window moves us into some premium tier. Is she right?**

Not on Claude 4.6 and later models or on Claude Mythos Preview. Those models include the full 1M token context window at standard pricing, so a 900k-token request and a 9k-token request are billed at the same rate per token. On Claude Sonnet 4.6, where base input costs $3 per million tokens, 9k uncached input tokens come to $0.027 and 900k come to $2.70. The total grows because there are more tokens, while the rate stays put.

She would have a point about one model. Claude Haiku 5.5 is the exception: it is priced by prompt length, and requests with prompts over 100,000 tokens pay higher prices.